**Decision guide: should a Claude Code self-hosted runner use the Anthropic git proxy?**

Self-hosted environments, in public beta on Team and Enterprise plans, run Claude Code cloud sessions on your own runners. The Anthropic git proxy (Anthropic-managed git, enabled with `--use-anthropic-git-proxy`) has Anthropic serve git for those sessions. Three questions settle whether it fits.

**Where do the repositories live?** Anthropic serves a session only when every one of its repositories is on github.com. GitHub Enterprise Server isn't supported yet. If a session includes a repository on any other git host and lands on a runner with the proxy on, it fails to start. For such environments, give the runner its own credentials.

**Does the runner already authenticate to the git host?** A runner that reaches your git host with its own credentials works with any host and doesn't need the proxy. The proxy's benefit is an image with no SSH keys, credential helper, `.netrc`, or other git credentials for the session.

**Do sessions pull code from outside their own repositories?** Anthropic provides credentials only for repositories that are part of the session. Sharing the same git host is not enough. These get no credential when they sit in another repository:

- a private submodule
- a dependency that a package manager fetches with git
- a plugin marketplace

The proxy still fits if session creators add every needed repository when they create the session. Owners of cloud scheduled tasks have the same duty, since each run is a session with the task's repositories.

Choose the proxy when all repositories are on github.com and people can list them up front. Run that runner as a dedicated user or in a container, because the flag replaces the global git config of the user it runs as.